## The root of `inputSchema` in a file-receiving tool

The root of `inputSchema` needs to stay free of four keywords in an MCP tool that receives files from Claude: `x-mcp-file`, `allOf`, `anyOf`, and `oneOf`. With any of them at the root, calls of the tool might not reach the server. Other root keywords, `patternProperties` among them, can stop file transfers. A working root holds `type`, `properties`, and `required`, for example:

```json
"required": ["folderId", "file"]
```

The `x-mcp-file` marker belongs on the file object of a top-level argument such as `file`. These rules apply to the experimental `io.modelcontextprotocol/files` extension.